`claude-fable-5-1` remains a valid model ID: it selects Claude Fable 5.1, the previous Fable, which is still served. New work should prefer `claude-fable-5-2`. Per million tokens (MTok), Claude Fable 5.1 charges $10 for input and $50 for output, matching Claude Fable 5. Its batch price is $5/$25. Its cache reads cost $0.25/MTok, which is 0.025x the input price and a quarter of the Claude Fable 5 rate.